**The (observe mode) title on merge queue checks**

A check title that starts with **(observe mode)** on a GitHub merge queue commit means that Claude Approvals last evaluated the pull request in observe mode, when the policy wasn't being enforced. Claude Approvals is the check that reports who has to approve a pull request under your policy file. For such a pull request, the queue commit's check normally ends neutral. GitHub counts neutral as passing, so this result doesn't hold the merge back.